A two-person team behind a marina weather-briefing app already uses Claude Code daily. One of them opens a session, ready to paste in the client roster and ask for a script that finds which marinas can get no-retention service.

Claude Code has a prompt for this job, and the roster stays out of it. Run `claude update` first. Then, in the repository that builds the app's requests, run:

```text
/claude-api customer-zdr-eligibility
```

Claude Code writes the code for the check of which end customers are eligible for zero data retention (ZDR). End-customer names and Anthropic's eligibility list must not be pasted into Claude Code. The prompt doesn't work when telemetry is off, when Claude Code runs through a cloud platform, or when it runs through a Claude apps gateway, so the team should confirm its setup before trying.